The `jobs/` folder of a Binder Gauntlet run (binder-gauntlet skill, anthropics/life-sciences repository) holds every script that Claude wrote for a GPU step, each with its log. On Kubernetes it also contains the manifest that Claude applied. The guide explains that these files, together with the session transcript, record what ran during the miniprotein binder design run, and it says to keep them with the outputs.